**Q: Since Claude Managed Agents is hosted, I assumed Anthropic takes care of every tool call. Does my client have to do anything for the custom tools I gave the agent?**

Yes, your client has work to do. Anthropic runs the agent loop in Claude Managed Agents, but calls to custom tools arrive on the session's event stream as `agent.custom_tool_use` events, and your runtime code has to handle each one.

Give your event loop a branch that matches on the `agent.custom_tool_use` event type, and make sure it covers every custom tool the agent has. This is a separate duty from permission prompts, where a tool-use event with an `evaluated_permission` of `ask` is answered with `user.tool_confirmation`.